An appeal of a rejected submission in Anthropic's directory has to come first, ahead of any edit to the plugin and ahead of resubmitting it. A rejection is the decision that stops a plugin submission until it is resubmitted. Once the developer has edited the plugin or selected **Resubmit for review** in the developer portal (claude.ai/directory/manage), that rejection can no longer be appealed.